Attaching a Bundle is a typical repeatable change in the Claude Tag API, a beta available to Claude Enterprise organizations only. The attachment is represented by a Bundle target, whose `id` starts with `btgt_`. When the same attach request is sent a second time, the API answers `200` and returns the Bundle target that already exists. The same principle covers every change except creating a Bundle: a repeated request leaves the resource in the state that the first request produced.